The authorization code in Zoom OAuth is a temporary code that an application exchanges for an access token, the credential that authenticates API requests. The oauth skill of the partner-built Zoom plugin, in Anthropic's knowledge-work-plugins repository, gives it a lifetime of 5 minutes. Only User OAuth and Device Flow use it. It works one time and becomes invalid once the exchange has taken place.